Ninety days is the lifetime to keep in mind while an old MCP tunnel in Claude Enterprise awaits replacement. Until the new tunnel takes over, check that renewal is running for the Helm or Docker Compose install. The item that lapses at 90 days is the server certificate of the tunnel whose page shows the banner "This is a beta tunnel".